**Q: If our workspace has Enterprise Frontier Safeguards, is everything that touches a Claude Messages API call covered, including uploaded files and code execution?**

Not everything. Enterprise Frontier Safeguards (EFS), the beta Zero Data Retention offering, covers requests to the Messages API in a workspace configured for EFS, whichever model they use.

Data that Claude Platform features store for their own use is outside that coverage, even when the feature is used within a Messages API request. Examples include:

- code execution containers
- Files API uploads
- Batch API results
- Claude Managed Agents sessions

So a Messages API request that runs code execution is covered as a request, while its container is not. Check the data retention of each feature you use separately.